A market maker's back-office analyst picks a lesser-used exchange from the list while connecting accounts to Tres Finance. He has his keys ready, but no list of credentials to enter comes back for that exchange.

The tres-wallets-upload skill in the TRES Finance plugin for Claude Code learns which credentials to collect from the TRES MCP query `exchangeRequiredFields`, passing the exchange's lowercase `id`:

```graphql
query ExchangeRequiredFields {
  exchangeRequiredFields {
    requiredFields(exchangeName: "<exchange_id_lowercase>") {
      name
      type
      description
      mapping
    }
  }
}
```

When `exchangeRequiredFields` returns empty, the skill tells Claude to inform the user that this exchange may need manual setup and to link to the guide. The wording is "may need", so manual setup is a possibility and is not certain. The exchange flow's guide is the Tres Finance Exchange Integration Guide at https://help.tres.finance/article/integrating-your-exchange-accounts-with-tres-finance, which is where the analyst goes next.